A 200k-token context window is the smaller size found on some Claude models; most have 1M tokens, which is the maximum. The size also determines how many images or PDF pages one Claude API request may include. The limit is 600 in general and 100 on a model with a 200k-token window. Request size limits may be reached sooner when many images or large documents are sent.